Within 10 working days of first receiving notice of an unanticipated adverse device effect, a sponsor that conducts an evaluation under 812.46(b) has to share the results. The recipients are FDA, every reviewing Institutional Review Board and the participating investigators. If FDA later requests additional reports on the effect, the sponsor submits those as well. Section 8.3.6 of the FDA clinical protocol template in Anthropic's clinical-trial-protocol skill draws these duties from 21 CFR 812.150(b)(1).